A member of a Claude Team or Enterprise organization might want to shut their personal Claude account without carrying any chats or projects into the organization. The voluntary migration choice for that is called "Start fresh." It is permanent: the account is closed and Anthropic deletes its data according to its retention practices. Most people are offered a download of their data on the next screen, but original uploaded files aren't part of that download.